`type` and `reason_code` are the parts of `event.evaluation` that a Claude Managed Agents client should keep as an audit record of tool-use events. Logging code has to accept values it has never seen in either one. The rule is to branch on the values the client knows and let unknown ones pass through unchanged. Writing out the whole object, as this TypeScript loop does, preserves both kinds:

```ts
for await (const event of stream) {
  if (event.type === 'agent.tool_use' || event.type === 'agent.mcp_tool_use' || event.type === 'agent.custom_tool_use') {
    console.log(event.id, JSON.stringify(event.evaluation))
  }
}
```